**Keeping absolute paths out of a workflow script**

Claude writes both the JavaScript orchestration script and the agent prompts inside a Claude Code dynamic workflow, and either could name files. To keep absolute paths out of them, the Claude Cookbook example ends its prompt by telling Claude that the working directory is already set and that files should be named like `investor_update.md` or `sources/monthly_sales.csv`. Those relative paths resolve because subagents work in the session's working directory, which the Python Agent SDK takes from the `cwd` option:

```python
options = ClaudeAgentOptions(cwd=str(WORKSPACE), model=MODEL)
```